An engineering lead has tested claims screening on a small sample, and now has to plan for several hundred thousand claims. He wants to know what changes at that size.

The fraud-detection skill in Anthropic's anthropics/healthcare repository runs small corpora in memory: `loadCorpus` loads the claims, and detectors, the deterministic checks, iterate an array.

Its documented scale path for 250K+ claims runs the detectors as DuckDB joins instead. Claims stay in-table, and each `dNN-*.js` detector file issues:

```
CREATE TABLE findings_dNN AS SELECT … FROM claims JOIN <ref>
```

The agents change as well. The adjudicate and synthesize agents query per NPI, the provider identifier, on demand instead of receiving the full sweep. The reference tables that those joins need are already in place.